An online furniture store lets its catalog agent rewrite thousands of product descriptions by spreading the job across many background agents. The developer estimated spending from the lead agent's conversation alone and set no cap.

That estimate misses the workers. In Claude Managed Agents (beta), dynamic workflows let an agent start a workflow run, in which the server runs many agents in phases, and every agent in the run uses tokens. A session whose agent has workflows enabled therefore needs a session budget, passed at creation. With the Python SDK:

```python
session = client.beta.sessions.create(
    agent=catalog_agent.id, environment_id=env.id, async_tools={"type": "enabled"},
    budget={"type": "limit", "max_list_cost": {"amount": "2500", "currency": "USD"}},
)
```

The amount is in cents, so `"2500"` is $25. Workflows are on by default for the `multiagent_20261001` type, so the budget is needed unless the agent's `multiagent` block says `workflows: {"type": "disabled"}`.